Cursors and page tokens in Anthropic's Compliance API are safe to reuse on retry. One taken from a successfully returned page remains valid, and a request that fails with a 5xx response, a timeout, or a network error leaves the position where it was. Send the same request again with the same cursor. Switch to the next cursor only once the page it points past is stored. Local session `page` tokens are the exception over longer pauses and should be used within 24 hours.